When one data-cleaning job at an analytics firm goes wrong, the operator logs in to the server and kills the whole process. She would prefer to end just that job from her admin console.

Self-hosted Claude Managed Agents (beta) offers `POST /v1/environments/{environment_id}/work/{work_id}/stop`. It asks the worker, the process handling a specific session, to shut that session down. The session is identified by the ID of its work item in the environment's queue. With the Python SDK, the work ID comes first and the environment ID is a keyword argument:

```python
import os

import anthropic

client = anthropic.Anthropic()

work = client.beta.environments.work.stop(
    os.environ["ANTHROPIC_WORK_ID"],
    environment_id=os.environ["ANTHROPIC_ENVIRONMENT_ID"],
)
print(work.state)
```

The call returns the work item, including its `state`. From a terminal, the CLI equivalent is `ant beta:environments:work stop`. Her console should run outside the worker host and use the organization API key.